**Q: What gets weighed when someone claims fair use?**

Fair use under 17 U.S.C. § 107 turns on four factors, analyzed as a whole. The infringement-triage skill in the ip-legal plugin of Anthropic's claude-for-legal repository lists them this way:

1. The purpose and character of the use, covering transformativeness and whether the use is commercial or non-commercial.
2. The nature of the copyrighted work, meaning factual or functional versus creative.
3. The amount and substantiality of the portion used.
4. The effect on the market for the original.

The skill's copyright output presents the fair-use balance with the words "the triage does not conclude," leaving the decision to an attorney.